`budget_reached` is how a Claude Managed Agents (beta) session pauses once it hits its hard dollar budget. That cap comes from `budget`, which you set when creating the session. The amount is expressed in cents, so "500" means $5. A paused session can continue: change the budget or remove it, and the session resumes.